A surgery center's operations director suspects that some vendor agreements renew by themselves, and his files are a mix of PDFs, spreadsheets and Word documents. With the Claude for Healthcare plugin from Anthropic installed, its Contract Reasoning skill can take the question once the files are in a corpus, meaning a folder under `corpora/` in a project directory. Accepted types are .pdf, .docx, .xlsx, .pptx, .txt, .md and .html, though Office files and scanned PDFs need the liteparse extractor installed. In his terminal:

```bash
mkdir -p corpora/mycontracts
cp your-contracts/* corpora/mycontracts/
```

He then starts Claude Code from that same directory and asks:

```
/contracts which of these have an evergreen renewal clause?
```

The skill reads the contracts in on first use.